A draft AI usage policy can be incomplete in two ways: a detail is missing, or the organization has no position yet. Missing details, the "fill in the specifics" items, get inline `[review]` flags. The "we don't have a position here yet" items are gathered at the end of each policy section as 2-3 decisions that the attorney must make before it is ready. The ai-governance-legal plugin's policy-starter skill, in Anthropic's claude-for-legal repository, calls this second group open questions.